**Q: Here's something I keep wondering about. If I hand two people host tokens for the same Zoom Video SDK session, who actually ends up in charge? And what if a regular attendee gets there before either of them?**

Join order settles the first case. According to the Video SDK authorization reference in the partner-built Zoom plugin for Claude, the role comes from the `role_type` claim in each user's JWT (JSON Web Token). The first user to join with `role_type` 1 becomes host, and later joiners with `role_type` 1 become co-hosts. Order makes no difference for `role_type` 0: those users are participants whether they join first or later, so an early attendee with `role_type` 0 doesn't become host by arriving first.